**Worked example: reading three Claude Security events for one scan project**

An administrator pulls these records from the Claude Compliance API endpoint `GET /v1/compliance/activities`. Each record also has an `actor`, which is omitted here, and the identifiers are shortened.

```json
[
  {"type": "claude_security_scan_project_asset_added",
   "asset_id": "asst_...", "scan_project_id": "spj_...",
   "workspace_id": "wrkspc_...", "access_via": "owner"},
  {"type": "claude_security_scan_project_asset_removed",
   "asset_id": "asst_...", "scan_project_id": "spj_...",
   "workspace_id": "wrkspc_...", "access_via": null},
  {"type": "claude_security_knowledge_document_deleted",
   "memory_id": "mem_...", "scan_project_id": "spj_...",
   "workspace_id": "wrkspc_...", "access_via": "organization_capability"}
]
```

The first record says that a repository, identified by `asset_id`, was added to the Claude Security scan project in `scan_project_id`. The second says that a repository was removed, and its `scan_project_id` names the project that lost it.

The `null` in the second record is valid. On both asset activities and on the four knowledge-document activities (created, updated, deleted, version restored), `access_via` is optional and nullable. When set, it is "member", "organization_admin", "organization_capability", "organization_share", "owner" or "unspecified".

In the third record a knowledge document was deleted. On this activity "organization_capability" means that the actor used one of the organization's all-projects capabilities, such as "Manage all projects", which apply to every project in their workspace. Other values would tell a different story about the deletion. The value "owner" would point to the scan project's owner, and "member" to someone added individually. With "organization_share", the project is shared with the actor's organization, while "organization_admin" indicates an administrator of the organization's security scanning. Had no project relationship been involved, the deletion record would not contain the field.